**Worked Example: From a Question to a Dashboard with the PostHog Connector for Claude**

Suppose a product analyst wants to see a trend in PostHog data and then keep it on a dashboard. The steps below match each stage to tools on the PostHog connector's Claude marketplace listing, going by what the tool names indicate.

**Step 1: Ask the question.** The listing says analytics can be queried with HogQL or with natural language. Two query tools are listed. The name `query-generate-hogql-from-question` describes producing HogQL from a question, and `query-run` describes running a query.

**Step 2: Read the result.** According to the listing, results come with inline charts, so the analyst can view the trend while staying in the conversation.

**Step 3: Create an insight.** The tool named for this is `insight-create-from-query`. The other five insight tools are `insight-get`, `insights-get-all`, `insight-query`, `insight-update` and `insight-delete`.

**Step 4: Pick or create a dashboard.** For existing dashboards the listing has `dashboards-get-all` and `dashboard-get`. For a new one it has `dashboard-create`.

**Step 5: Place the insight.** The name `add-insight-to-dashboard` matches this stage.

**Step 6: Adjust the dashboard.** Three of the seven dashboard tools remain: `dashboard-reorder-tiles`, `dashboard-update` and `dashboard-delete`.

Written as a sequence of tool names, one path through the example is:

```
query-generate-hogql-from-question
query-run
insight-create-from-query
dashboard-create
add-insight-to-dashboard
dashboard-reorder-tiles
```